A developer who wants Claude's help building a custom video experience for iOS on Zoom's Video SDK, whether the interface is written in UIKit or in SwiftUI, has a dedicated platform skill available. That skill is the iOS Video SDK skill, which ships inside the Zoom plugin. Anthropic's knowledge-work-plugins GitHub repository holds the Zoom plugin under its `partner-built` directory, which marks it as a partner-built Claude plugin.